**Annotated environment: the variables that `setup init` reads for an MCP tunnel**

Several inputs to `setup init`, the provisioning command for MCP tunnels on Claude Platform (research preview), arrive through environment variables. The listing below uses placeholders and attaches to a tunnel that already exists.

```bash
API_URL=<Claude API base URL>
TUNNEL_ID=tnl_...
ANTHROPIC_FEDERATION_RULE_ID=<rule ID>
ANTHROPIC_ORGANIZATION_ID=<organization ID>
ANTHROPIC_WORKSPACE_ID=<workspace ID>
ANTHROPIC_IDENTITY_TOKEN_FILE=<path to identity token>
```

**Two variables stand in for flags.** `API_URL` is the alternative to `--api-url`. The Claude API base URL is required and has no default, so one of the two must supply it. `TUNNEL_ID` is the alternative to `--tunnel-id` and holds the `tnl_...` ID of the tunnel to attach to. With neither set, `setup init` creates a tunnel, unless the output destination already holds a tunnel ID from an earlier run, in which case that ID is reused.

**The `ANTHROPIC_` variables handle authentication.** `setup init` authenticates through Workload Identity Federation (WIF). It reads the federation rule ID and the organization ID, and the workspace ID is optional. The identity token comes from exactly one of two variables: `ANTHROPIC_IDENTITY_TOKEN_FILE`, shown above, or `ANTHROPIC_IDENTITY_TOKEN`. An environment should not set both or omit both.

**One WIF variable is deliberately absent.** The listing has no `ANTHROPIC_SERVICE_ACCOUNT_ID`. The setup component derives the service account from the federation rule, so it does not need that ID as a separate setting.